**Modern MCP error codes `-32020`, `-32021`, `-32022` and `-32601`**

Four JSON-RPC codes in the error taxonomy of the modern (2026-07-28) MCP era pair with an HTTP status as follows.

| Code | HTTP | Meaning |
| - | - | - |
| `-32020` | `400` | A required mirrored header was missing or wrong. |
| `-32021` | `400` | The request omitted a client capability the server requires. |
| `-32022` | `400` | UnsupportedProtocolVersion; supported versions are in `data.supported`. |
| `-32601` | `404` | Method not found. |

A mirrored header is an `Mcp-*` HTTP request header. The MCP Inspector's Protocol tab renders each of these errors distinctly.